# Architecture decision record: effort policy for an overnight bug-fix queue

**Status:** accepted

**Context.** A nightly job sends coding tasks to an agent on Claude Opus 5.5 through the Claude API. Each task ships with tests, and results are read the next morning. The effort parameter, which controls how much thinking, tool calling and self-verification the model does, is currently `high` for every task.

**Options.** Anthropic computed these policies task by task from Claude Opus 5.5 runs on a SWE-bench Pro subset, with failed cheap attempts included in the cost:

1. Everything at `high`: 95.3% solved, $0.29 USD per task.
2. Start at `medium`, re-run failures at `high`: about 97%, about $0.24 USD.
3. Start at `low`, re-run failures at `high`: about 97%, about $0.17 USD.

**Decision.** Option 3. In that measurement 13% of tasks failed at `low`, and the combined policy cost a little over half of option 1.

**Rationale.** The policy is chosen to save money. The slightly higher pass rate is not part of the justification, since most of it comes from having a second try. Re-running the failures of a `high` run at `high` scored about the same on that subset and cost more.

**Consequences.**

- The policy depends on a failure signal, and here the tests provide it. Bad work that a weak test accepts is never escalated and passes through as a success.
- A task that fails its first pass occupies two runs' worth of wall-clock time. The overnight schedule absorbs that delay.
- Tasks whose outcome cannot be checked are outside this policy, because nothing would identify which ones to re-run.